Consider an app whose client sends a file identifier that the backend forwards straight to Claude. Anyone who submits someone else's identifier gets access to that person's uploaded content. The remedy is for the backend to record which user owns which file and to look up the ID itself. In the Claude Files API, `file_id` values are server-side references and should never be accepted from untrusted sources, end users included.